What an application can do to its own process, credentials or telemetry is not a review finding in the Anthropic SDK for Java. Neither is absent client-side validation, an unchecked API response, or an absent runtime type check on input the caller's types cover, and reviewers should not propose such checks for robustness or idiom. A missing check may be raised only for a value deciding a security or permission question, or for a read into a possibly non-object error body that would otherwise throw, whose fields still pass through as-is. These limits are set by the repository's REVIEW.md.